"DRI-ing Your Career," a webinar on claude.com dated October 13, 2026, about being the Directly Responsible Individual (DRI) for one's career, lists three things attendees will learn. The first is to set a career goal that is genuinely in one's control, called a "proximate objective," and to start planning it with a simple framework. The second is to get more out of feedback by telling what to act on from what to set aside. The third is to spot the signals that it is time to move on. Views expressed belong to the speakers, not Anthropic.